**The compaction boundary as the rule for stripping thinking**

The compaction boundary in a stored transcript should alone decide which turns lose their thinking: every assistant turn older than it goes out with none. This matters when client-side compaction retains a verbatim tail on a Claude API model with preserved thinking, such as Claude Fable 5.1 or Claude Sonnet 5.5, which checks thinking against the conversation as sent. A strip computed deterministically from the stored compacted transcript yields identical bytes on each later request, restarts included. A harness that re-derives its transcript from a store still holding the thinking needs a recorded marker to match that result.